**We're embedding Zoom Contact Center on our site, and I keep seeing a campaign key and a web key mentioned. They seem to come from the same admin page, so are they just two names for one thing?**

They are listed as separate variables with separate purposes. The Contact Center reference in the Zoom plugin, part of Anthropic's knowledge-work-plugins repository, describes `ZCC_CAMPAIGN_API_KEY` as campaign authorization for web embed, needed in campaign/web embed mode. It describes `ZCC_WEB_API_KEY` as the key for client-side Contact Center embed initialization, needed in Web SDK/embed mode. You are right about the shared location: both are found at Contact Center Admin -> Campaign Management -> Web and In-App -> Embed Web Tag. The reference also says to keep campaign keys out of client-side source control.